API deprecations published by Anthropic tell developers, including those using Claude Platform on AWS, what is being deprecated and which replacements are recommended. Retirement of older Claude models happens regularly, prompted by the launch of safer and more capable models. The complete list appears on the Model deprecations page at https://platform.claude.com/docs/en/about-claude/model-deprecations, where the recommended replacements are given alongside the deprecations.